Ravi runs a small refugee support group and has pieced together past December fundraisers from scattered help: a friend sketched the timeline, a volunteer wrote the letter, nobody reviewed it, and the report to the board came late. He wants one tool to stay with him through the whole effort.

The Claude Academy nonprofit marketing tutorial, "Plan a year-end campaign with Claude," shows Claude Cowork helping at each stage of a year-end campaign. Claude plans it around an operations lead's five hours a week. It drafts the appeal in the organization's voice, after checking that the parent in the story agreed to share it. Before sending, it flags tax wording for an accountant to confirm and says it can't find a source for one impact number. Afterward it produces a short board deck from the results. Ravi can follow that sequence for his own campaign.